**The crontab entry for `scheduled_review.py`**

This entry, added with `crontab -e`, runs the Claude Cookbook's Python Claude Agent SDK repository reviewer every night at 02:00:

```
0 2 * * * cd /srv/reviewer && . ./reviewer.env && flock -n -E 99 .review.lock .venv/bin/python scheduled_review.py /path/to/your/repo >> /srv/reviewer/review.log 2>&1 || echo "REVIEW-RUN-EXIT: $?" >> /srv/reviewer/review.log
```

It changes to the service directory, sources the environment file and appends output to `review.log`. The tail after `||` turns a failing invocation's exit status into a log line. Findings quote repository content, so give `review.log` the same handling as the repository it reviews.